**Q: I'm new to the MCP tunnels part of the Claude API. What can I do with tunnel certificates through the organization endpoints, and are they safe to build on?**

The Claude API's beta organization reference has a Tunnel Certificates group, filed under MCP tunnels, with four operations. You can create a tunnel certificate, list the certificates for a tunnel, get a single certificate, and archive one. Every one of the four carries a "Deprecated" label, so none of them is exempt. Their paths all begin with `/v1/organizations/tunnels/{tunnel_id}/certificates`, where `{tunnel_id}` stands for the tunnel in question. Create and archive are POST requests, while list and get are GET requests. Keep the deprecated status in mind before writing new code against any of them.